Anthropic's `k12-lesson-plan-creation` skill tells Claude what to do after presenting the quick draft, the in-chat preview of a lesson. Claude is to ask what's next in plain chat rather than with pickable options, because a typed reply can carry the changes themselves and a picked option cannot. When the teacher requests changes, Claude applies them to the draft in chat and presents it again, since changes are quick at this stage.